Cutting off a slow custom tool call affects less than a developer might fear, but it may not be final. Only the calling script gets the error, the agent's remaining scripts carry on, and the agent might request the same tool again. So a Claude Managed Agents client using async tools (beta) makes repeats safe and sets a time limit on every call its code answers. When that limit passes, it stops the work and sends `user.custom_tool_result` with `is_error` as `true`.